**We write our Claude Tag Bundle instructions in Japanese. How long are they allowed to be?**

The ceiling is 10,000 bytes of UTF-8, and Update Bundle returns `400` when the `instructions` text is longer. The unit is bytes, not characters. Japanese characters take more than one byte each in UTF-8, so you'll reach the limit with well under 10,000 characters. Measure the encoded text before you send it, for example in Python:

```python
size = len(instructions.encode("utf-8"))
if size > 10000:
    print("Too long by", size - 10000, "bytes")
```

A plain `len(instructions)` counts characters and would let oversized text through. The limit applies to Bundles in the Claude Tag API, which is a beta available to Claude Enterprise organizations only.